The Summ connector lets a user confirm that an import has finished syncing. As its Claude marketplace listing puts it, the check is meant to happen "before relying on the numbers". The user asks their AI assistant for this confirmation once the assistant has been connected to their account at Summ, a service that produces crypto tax reports from transaction history.